Some replies from a spreadsheet-cleanup agent take far longer than others. Its developer, who runs it on Claude Managed Agents, wants to know whether the time goes to the model or to shell commands.

OpenTelemetry tracing breaks each agent turn into spans, the individual steps of a trace. Inside an `anthropic.session.turn` span, he finds:

- An `anthropic.model_request` span for each model request.
- A tool span for each tool that the Claude API runs, such as `anthropic.tool_use bash` with `gen_ai.tool.name` = bash. The OpenTelemetry tool span reference lists some cases that get no such span.
- A span for each outcome evaluation.

A turn can also hold a nested `anthropic.session.turn` span for a turn on another thread, with its own model requests. He opens a slow turn and compares the durations of these children to locate the delay.